For a home-made deletion log, the developer of a laundromat machine-status assistant lists the bucket every night and compares the results. The log shows what left but never who removed it.

For an Enterprise Frontier Safeguards (EFS) Amazon S3 bucket, turning on CloudTrail data events records each delete that a role makes, and each event names the role and its source identity. Lifecycle expiry is not in those events, so files that simply aged out leave no entry there.

Some activity comes from Anthropic's checks. "Test setup" and later checks read the bucket's configuration and try the roles; some tries are meant to be refused. They also write, read and delete one small test object under `verify/` or `safeguards-data/verify/`. The check for transcripts writes and deletes one under `transcripts/test-setup/`.